**Doesn't the vault also mask secrets that come back in responses?**

*I figured the protection ran both ways, so I let the agent's client log in with the stored secret and fetch its own session token.*

It runs one way. In Claude Managed Agents (beta), an `environment_variable` vault credential swaps a placeholder for the real secret on outbound requests only. When a client in the sandbox uses that secret to fetch a session token, as in an OAuth client-credentials grant, the returned token arrives in the sandbox unredacted. The original secret stays hidden, but the token obtained with it does not.

For exchange-based flows like yours, move the exchange out of the sandbox. Perform it yourself, then store the resulting token in the vault in place of the secret that produced it.